**One result-building helper for every tool can break browser requests**

Consider code that builds all `tool_result` blocks through a shared function. If the function never labels results, answers to browser member calls such as `read_page` are rejected. If it labels everything, answers to calls that weren't member calls are rejected instead. The Claude API returns `invalid_request_error` in both situations, and also when the label holds a different value. With the browser use tool (`browser_toolset_20260801`), the helper has to check whether the call was a member call and, only then, set `toolset_name` to exactly `browser`.